A backend engineer named Tomás is sketching an agent with the Claude Agent SDK and has three kinds of tools in mind. One should read files on the machine where the agent runs. Another lives on a web address that someone else hosts. The third is logic he would rather keep inside his own application, with no separate program to launch. He wonders whether he needs three different mechanisms.

All three fit the Model Context Protocol (MCP), the open standard for connecting agents to external tools and data. MCP servers used with the Agent SDK can run as local processes, connect over HTTP, or execute directly within the SDK application.

For the file tool, Tomás gives a `command` and `args`, such as `npx` with `@modelcontextprotocol/server-filesystem`. For the hosted tool, he sets `type: "http"` and a `url`. The in-application logic becomes an in-process SDK server listed in `mcpServers`.